The marketplace-considerations reference of the command-development skill (plugin-dev plugin, anthropics/claude-plugins-official) treats attention to detail as part of professional polish for Claude Code slash commands distributed through marketplaces. It gives seven output details that matter, covering symbols, layout, number formatting, color, progress reporting and confirmation:

```markdown
<!-- Details that matter -->

✓ Use proper emoji/symbols consistently
✓ Align output columns neatly
✓ Format numbers with thousands separators
✓ Use color/formatting appropriately
✓ Provide progress indicators
✓ Show estimated time remaining
✓ Confirm successful operations
```